**We have an announcements channel shared across our Slack Enterprise Grid, and Claude shouldn't speak up in it. I figured I'd just remove it from Claude Tag. Good idea?**

Not for that goal. When Claude must stay off in a channel shared across an Enterprise Grid, keep the channel in Claude Tag and limit Claude in it. A removed channel inherits whether Claude is on, and the usual precaution of checking the workspace's `enabled` setting through List Slack Workspaces isn't sufficient for a Grid-shared channel.

Removal isn't a dependable cleanup here either: the memory and other data of a channel shared across an Enterprise Grid can remain afterward. Those API calls belong to the Claude Tag API, a beta offered to Claude Enterprise organizations only.